**The stderr line behind an unexpected exit 1**

`claude plugin eval`, Claude Code's plugin testing command, writes a line to stderr that names the cause when it exits 1 even though every case scored at or above `--threshold`, the required score. This line is written under `--json` as well. Two examples of causes it reports are a case file that failed to load and runs that ended on an API error, such as a rate limit or a plan usage limit.